When a Terraform destroy fails with a message from the Anthropic API and the External Storage stays in Terraform's state, one documented cause is that the storage is in use: the API will not delete storage in that condition. Changes that replace the storage fail in the same way. The behavior applies to the `anthropic_beta_external_storage` resource of the Anthropic Terraform provider.